Ravi's platform has been approved by Anthropic to record that a customer qualifies under a published policy. In testing, he invents a key called `my_policy_check`, and it is rejected.

He is using `policy_attestations`, an optional parameter of the Claude API's beta Create User Profile endpoint (`POST /v1/user_profiles`). It records policy attestations on the new profile, keyed by attestation key, and each value says how the platform established the attestation. Keys must be attestation keys that Anthropic has published, for example `efs_edc_20261119`; any other key is rejected.

Two further conditions apply. The request needs the `platform-efs-attestation-2026-11-05` beta header, and only platforms that Anthropic has approved for this can send the parameter. A key sent with `null` as its value records nothing, so Ravi's real requests need an attestation object under each key.